# Worked example: two questions, one loop, with Claude on Amazon Bedrock

The Python function below manages a conversation in which Claude has a datetime tool. The helpers are developer-written: `chat` calls Claude and returns `parts`, `stop_reason` and `text`, `run_tools` executes requested tools, and the two `add_` functions append messages.

```python
def run_conversation(messages):
    while True:
        result = chat(messages, tools=[get_current_datetime_schema])

        add_assistant_message(messages, result["parts"])
        print(result["text"])

        if result["stop_reason"] != "tool_use":
            break

        tool_result_parts = run_tools(result["parts"])
        add_user_message(messages, tool_result_parts)

    return messages
```

**Run 1: a question that needs the tool.**

```python
messages = []
add_user_message(messages, "What time is it?")
run_conversation(messages)
```

In this run Claude requests the datetime tool. The response's parts are first saved whole as an assistant message. The stop reason is then found to be `"tool_use"`, so `run_tools` executes, and its output is appended under the user role. The loop calls Claude again with the longer history. Once a response arrives with a different stop reason, that response is saved too and the loop ends.

**Run 2: a question that needs no tool.**

```python
messages = []
add_user_message(messages, "What is 1+1?")
run_conversation(messages)
```

Here Claude answers directly and makes no tool call. The reply is saved as an assistant message, the comparison with `"tool_use"` triggers `break`, and `run_tools` never executes.

Nothing in `run_conversation` mentions time or arithmetic. The stop reason alone chose the path in both runs, with no special case for either kind of question.